Two people at a used-car dealership have different chores. Priya leads the sales team and needs a summary for the morning huddle, another at closing time and one for the week. Tom maintains the sales software and has to add a new hire and change the steps a deal moves through. The dealership uses the Supersei sales CRM, and the Supersei CRM connector for Claude serves both of them. Managers get ready-made standup, end-of-day and weekly reviews, so Priya can ask Claude for the one she needs. Admins can manage pipeline stages (those deal steps), custom fields, scoring rules, roles, users and workspace settings, which covers Tom's list. According to the connector's listing, Claude inherits the Supersei role of the person it signs in as.